**Weekly runs or mid-run steering: which feature applies?**

Two developers use Claude Managed Agents, a beta product, with different goals. The first wants an agent to repeat a cleanup job every week according to a cron schedule, and the feature for that is scheduled deployments. The second wants to react to what an agent reports and redirect it before the work is over, which is the purpose of the session event stream.